A chief marketing officer is reviewing draft brand guidelines and wants to know which parts rest on solid ground before she circulates them. The guideline-generation skill in Tribe AI's Brand Voice plugin for Claude Cowork gives each section a confidence score, using the methodology in `references/confidence-scoring.md`.

There are three levels. High confidence means 3+ corroborating sources, with explicit guidance found. Medium confidence means 1-2 sources, or a finding inferred from patterns. Low confidence means a single source, an inference, or conflicting data.

If her terminology section is backed by explicit guidance and three documents that agree, it fits the high level. If two decks contradict each other on tone, that is conflicting data, which falls under low. Because the scores are assigned per section, she can tell the stronger parts of one document from the weaker ones.